**How to Go from a Topic to a Downloaded Deck with SlidesGPT**

SlidesGPT, a presentation plugin in the Claude marketplace, turns a topic into slides. The steps below follow the order that its marketplace listing gives, using a talk on urban beekeeping as the example subject.

**Step 1: Name the topic.** Everything starts with what the presentation should be about. In this example, the user states that the topic is urban beekeeping.

**Step 2: Let SlidesGPT generate the slides.** According to the listing, SlidesGPT produces the presentation slides once it has a topic.

**Step 3: Export.** The listing's final step is that the user can export to PowerPoint.

Alongside these three steps, the listing names features for shaping the deck. SlidesGPT can generate a structure and outline for a presentation, which for the beekeeping talk would mean an outline of what the talk covers. The user can choose layouts and themes. Slide content can also be refined in a chat-based conversation, so changes to the beekeeping slides can be worked out through chat messages.

PowerPoint is the export format named in the three-step description, but it is not the only one. The listing says that presentations can be exported and downloaded as PowerPoint, Google Slides, PDF, "and more." The beekeeping deck could therefore be downloaded as a PowerPoint file, in Google Slides format or as a PDF.